**The system `init` message and plugins (TypeScript Agent SDK)**

The system initialization message is where successfully loaded plugins appear in a Claude Agent SDK session. TypeScript code identifies it by `message.type === "system"` together with `message.subtype === "init"`. Three fields are useful: `message.plugins` gives each plugin's name and path, `message.skills` lists skills, and `message.slash_commands` lists commands. This check sits inside the `for await` loop over `query()`:

```typescript
if (message.type === "system" && message.subtype === "init") {
  console.log("Plugins:", message.plugins);
  // Example: [{ name: "my-plugin", path: "/absolute/path/to/my-plugin" }]
  console.log("Skills:", message.skills);
  console.log("Commands:", message.slash_commands);
}
```